Repeated 404s from the Compliance API's Security posture endpoint call for a person, once, when the organization returned a 200 before and the 404 appears on several runs in a row. First ask someone with access to the Security posture page whether the page was turned off for that organization. If it was not, contact your Anthropic representative. Possible causes include deletion of the organization, or the end of your access, Security posture, or the endpoint for it.